How do you offer Claude a tool and still read the reply incrementally in Python? Describe the tool as a dictionary: what it is called, what it does, and a JSON schema for its arguments, under the keys `name`, `description` and `input_schema`. Then hand that list and a tool choice to the Anthropic Python SDK's stream helper, `client.messages.stream()`. This version targets `claude-opus-5`.

```python
import anthropic

client = anthropic.Anthropic()

weather_tool = {
    "name": "get_weather",
    "description": "Get the current weather in a given location",
    "input_schema": {
        "type": "object",
        "properties": {
            "location": {
                "type": "string",
                "description": "The city and state, e.g. San Francisco, CA",
            }
        },
        "required": ["location"],
    },
}

with client.messages.stream(
    model="claude-opus-5",
    max_tokens=1024,
    tools=[weather_tool],
    tool_choice={"type": "any"},
    messages=[{"role": "user", "content": "What is the weather like in Denver?"}],
) as stream:
    for text in stream.text_stream:
        print(text, end="", flush=True)
```